# Questions and Answers: When Config Looks Right but Nothing Works

These answers draw on `skills/triage/references/deploy-rollout.md`, the deploy-rollout triage reference in Anthropic's On-Call Kit (anthropics/oncall-kit).

**Where should Claude look before forming a theory?**
In `lessons.md`, for entries tagged `#deploy-rollout`. The reference places this under known causes and asks that it happen before any theorizing.

**Why does the file include a long story about a webhook?**
It carries a worked investigation, written journal style, of a fictional incident in which a deploy-status webhook went dark. The stated reason for keeping it is that the investigation's shape comes back even when its details differ.

**What are "paper checks"?**
They are a table of everything that should make the system work, with each item verified. The reference calls the table its signature move. If every row passes and the system still fails, further config review is the wrong next step; the responder should read what actually arrives at the receiver.

**The end-to-end test passed. Doesn't that settle it?**
Only if the test came in through the same door as production traffic. One that injects a payload downstream of the sender leaves the sender unexercised. Where the real sender can't be triggered, the honest record is a known coverage gap, not a green checkmark.

**The grant lists the calling service, so why are there 403s?**
A caller that authenticates through a forwarding proxy shows up at the receiver under the proxy's service identity, and a grant naming the originator does not cover it. The reference's rule is to ask "what principal actually arrives?", never "what did I configure?", and to take the receiver's log as the authority on identity.